After a year of experiments, a CRM administrator at a travel agency finds the company's Faraday account cluttered with old uploads and webhook endpoints that nobody uses. He asks whether Claude can help tidy up as well as build.

Besides its create tools, the Faraday connector for Claude, which operates accounts on the Faraday customer context platform, lists these:

```
archive_resource
archive_use_case
delete_resource
delete_upload
delete_webhook_endpoint
force_update_resource
get_account
```

Two are archive tools and three are delete tools, alongside `force_update_resource` and `get_account`. The connector's naming rule tells him which to treat with care: `delete_*` tools are write tools that change the account, while `get_*` tools such as `get_account` are reads that return configuration and statistics. For his cleanup, `delete_upload` and `delete_webhook_endpoint` name the two kinds of clutter he found.